The founder of a small recipe-sharing site read an example about clearing ad creatives and assumed he would need to rewrite all the code to check user posts.

That example is the Claude Cookbook guide "Content policy enforcement with Claude", a Python notebook in which Claude compiles written policy into JSON rules and extracts typed fields from content. Nothing in the pipeline is specific to advertising except three data files, which together define a domain:

- `schema.json`, the extraction schema of fields to pull from each piece of content
- `context.json`, the schema of context keys (the ad domain uses keys such as `state` and `channel`)
- `policies.md`, the policy in plain English

To moderate recipe posts, he supplies those three files for his site and keeps the compiler, extractor and rule engine as they are. The notebook stores each domain under `data/<domain>/` and demonstrates the swap with two non-advertising domains.